**Granting only the permissions that the action uses**

Read and write access to Contents, Issues, and Pull requests are the three repository permissions that the Claude Code GitHub Action uses. The official Claude GitHub App comes with a fuller set. A team that runs the action through Amazon Bedrock, Google Cloud's Agent Platform, or Microsoft Foundry and wants to grant just those three should create a custom GitHub App. Webhooks stay turned off during registration, since they play no part in this integration.